`The GitHub App preflight failed transiently (network or service hiccup) — retry in a moment to start from GitHub instead` is a Claude Code command-line message. It says that the preflight, an advance check involving the GitHub App, failed because of a temporary network or service problem. The remedy is to wait a moment and try again, so that the work can start from GitHub.